A developer branches off the line of work that is being prepared for the next release, knowing it already contains an incompatible change made by someone else. He worries that CI will blame his pull request for it. The CLAUDE.md file of Anthropic's anthropic-sdk-rust repository explains how this is handled where CI runs `detect-breaking-changes`, the job that checks the generated tests from a base against a contributor's branch.

The usual base is the `breaking-change-baseline` tag, or `main` without one, but two cases differ. Where the repository keeps a separate branch for the next release, a branch with commits of its own uses the commit where it left that branch, so a break that is already there doesn't fail it. And if one of the branch's own commits has a `breaking-change-baseline-<name>` tag, that commit is the base.